A data team that already keeps definitions in dbt, Looker, or Cube can bring them to Claude Data through existing MCP connectors. Approving queries directly inside Claude is the other option, open to anyone who holds write access to a Data artifact. Either route supplies certified queries, the beta feature that gives Claude approved queries to reuse in new dashboards; Team plans have it on by default, while Enterprise plans have it off.